**Briefing: How TRES Finance Plugin Skills Change Data in TRES**

Some skills in the TRES Finance plugin for Claude Code go beyond analysis and alter records in TRES Finance. This briefing covers four of them and the steps each takes before or while making a change.

**Swap repricing.** `tres-asc845-swap-reprice-skill` reprices the inflow legs of swaps under ASC 845 (Nonmonetary Transactions), with the aim of bringing a swaps/trade clearing account to a net balance of zero. It first queries subtransactions via MCP (the Model Context Protocol), then runs bundled Python scripts for preview and mutation planning. The write itself, `setManualFiatValue`, happens only once the user confirms.

**ERP rules.** For crypto organizations creating accounting rules for an ERP (enterprise resource planning) system, `tres-erp-rule-suggestions` fetches wallets, the chart of accounts, existing rules and transaction profiles through the TRES MCP. From these it proposes a layered rule set of inventory, behavioral and fee/gain-loss rules, aligned to the organization's cost basis mode. The set is applied with `upsertRule` only after approval.

**Contacts.** `tres-import-contacts` accepts a CSV or XLSX file headed Contact Name, Contact Address and Contact Tag. Parsing, row validation and a preview come first; `setCustomAccountName` / `setCustomAccountNameLabelTags` are then applied in batches, with progress and failures reported.

**Reconciliation gaps.** Where the TRES ledger and on-chain balances disagree, `tres-recon-gaps` queries the gaps, displays them and resolves them. Its interface is an interactive HTML dashboard offering plug-once and auto-fill actions.